Valid credentials and the `managed-agents-2026-04-01` beta header are not enough to unlock every feature of Anthropic's managed agent harness. Two features stay off until you request access at https://claude.com/form/claude-managed-agents, because they belong to a research preview that is more limited than the beta around it. The features gated this way in Claude Managed Agents are MCP tunnels and dreaming.